# Decision Guide: Choosing the Right Control in Claude Tag

Claude Tag runs Claude in shared team channels under an agent identity, meaning accounts of Claude's own that an admin configures. Each situation below points to a different control.

**The task involves a personal tool.** Use a direct message. DMs run on the user's individual claude.ai account, with that person's connectors, credentials and name on the result. Anthropic considers them the right place for work that should never live in a channel, such as email drafts or software only that user is licensed for.

**Channel members have different levels of privilege.** The identity belongs to the channel, so by default anyone in it can tag Claude. Admins can scope the channel's profile to its least-privileged member.

**Only some people should be able to ask.** On Enterprise plans, role-based access control (RBAC) lets admins decide which members can invoke Claude at all. A channel then governs both what the agent can reach and who can ask.

**Claude should not be in a channel.** Admins can disable Claude Tag in specific channels.

**Claude needs code.** Repository access sets which repos it can read and write to.

**Claude needs another tool.** Connectors are the tools and API keys it uses to do its job.

**The work is specialized.** Skills and plugins are folders of instructions, scripts and resources that Claude loads dynamically to improve performance on such tasks.

**A channel has its own context.** Standing instructions hold custom instructions and context for each channel.

**What Claude learns should stay out of the wider workspace.** Use a private channel. Each one has a distinct identity and its memory stays within that boundary, whereas public channels share a workspace-level identity.